**Q: We're on Team and turned on Restrict to your organization, so outside companies can't use Claude Tag in shared channels, right?**

Don't rely on that. On the Team plan, **Restrict to your organization** doesn't always require sign-in in Slack Connect channels (channels shared with another company), for the other company's people or for your own.

To stop Claude from answering there, go to **Claude's access > Channels**, open the **Slack** page, and on its **Advanced** tab set **How should Claude work in channels with guests** to **Restrict**. Repeat this on every workspace's or channel's page that has its own value. There is a side effect: Claude also stops replying in the channels with guests that those pages cover.